**Can I see the system prompt of an agent that a dynamic workflow made up?**

*I'm new to Claude Managed Agents. My agent ran a dynamic workflow and it seems to have defined helper agents I never configured. I didn't write their prompts, so are they hidden from me?*

They're visible. In a Claude Managed Agents (beta) session, each agent works in its own thread, a context-isolated event stream with its own conversation history. When the dynamic workflow (the workflow your agent wrote for the run) defined the agent on a thread, the system prompt it supplied shows up in the `system` field of that thread's `agent`. Go through the run's threads and read `system` on each such `agent`. Doing so takes no paid turn, since you aren't asking the agent anything.